**Once the native Zoom Contact Center video UI has launched in my mobile app, is my integration work basically over?**

Two steps remain. The Zoom plugin's scenario for mobile chat and video with the native Zoom Contact Center SDK, found in the contact-center skill in Anthropic's knowledge-work-plugins repository, sets recovery from interruptions as part of its goal, so its flow continues past launching the UI. For video, the app handles disconnect/rejoin links. After that, the app ends the flow and releases service resources, which refers to the service it initialized earlier when it attached delegates or listeners and launched the UI. These are steps four and five of the five-step flow.